**Directory sync still reads Off. Should I redo the change?**

*So, our admin enabled directory sync (SCIM) about two minutes ago, and I pulled Security posture results from the Compliance API right after. `directory_sync_enabled` still has `current_value` of `Off`. I always heard that this endpoint is live, so I figure the save failed. Toggle it again?*

Hold off, because a short delay can explain this. The endpoint does evaluate every security control at the time you call it, yet a change from the last few minutes might not show in the response. An edit that is two minutes old falls inside that window, so the old value isn't evidence that the save failed. Wait a few minutes and repeat `GET /v1/compliance/organizations/{organization_id}/security_posture`, which evaluates the controls again, before you investigate the setting itself.